**A new compaction block on top of an old one**

A new compaction block, produced by compacting a Claude API conversation again (beta header `compact-2026-09-04`), covers the earlier summary plus each message that follows it in the compaction request. Turns omitted from that request become the new block's kept turns. On models with preserved thinking, such as `claude-haiku-5-5`, thinking generated once a block is in place is bound to that block. It remains valid through later compactions as long as they meet the conditions: a preserved-thinking model, unchanged and adjacent kept turns, and stable `system` and `tools`.